**I estimated the caching savings for our Claude API agent loop, and I'm not sure I believe my own spreadsheet. Is there anything to check it against?**

Yes. Anthropic publishes a range for prompt caching in agent loops: a several-fold cost reduction when cache hit rates are high. Treat that range as a sanity bound on your estimated ceiling, the most you expect caching to save. If your spreadsheet predicts a reduction well beyond several-fold, recheck which input you counted as shared and byte-stable, and which cache-read rate you applied, since that rate differs by model.

Keep the condition in view: the published result assumes high hit rates. The current figures are on Anthropic's Cost Optimization page, so compare against those.